The documentation lead at a hardware startup keeps sending agent-written setup guides back for the same reasons: missing steps and undefined terms. He knows what a good guide looks like and wants drafts checked against that standard before he reads them. The outcomes feature of Claude Managed Agents does this. Anthropic announced it in public beta on May 6, 2026, under the `managed-agents-2026-04-01` beta header.

The developer writes a rubric, a description of what success looks like. His might require that every step be present and every term defined. A separate grader then checks the agent's output against the rubric. The grader works in its own context window, apart from the agent that wrote the draft. It says what needs to change, and the agent takes another pass at the guide.